The reminder system in the Claude with Amazon Bedrock course is built from three custom tools, which are functions Claude can call through tool use. The first, "get the current date time", tells Claude the present date and time. The second, "add duration to date time", does the date arithmetic that Claude isn't perfect at. The third, "set a reminder", performs the action of creating the reminder.